**Will this failed Claude API response be retried from Java?**

Two checks answer the question. First, look for an `x-should-retry` header on the response: when it is present, its `true` or `false` value settles the matter, whatever the status. Without that header the status decides, and 408 (Request Timeout), 409 (Conflict), 429 (Too Many Requests) and any 5xx server error lead to another attempt. Timeouts and connection errors are repeated too. These rules make up the automatic retry feature of the Anthropic Java SDK.